**`/claude-api` skill: OpenTelemetry updates**

The `/claude-api` skill received two OpenTelemetry updates in Claude Code 2.1.309 (October 22, 2026). First, it was updated to reflect that service account keys and Workload Identity Federation tokens can now manage OpenTelemetry destinations. Second, when asked to add OpenTelemetry, the skill began offering API tracing alongside SDK tracing, so a developer is shown both options.